Two colleagues at a software agency want help with different material. Priya has code that needs changing and testing. Tom has a stack of requirement documents and needs a written draft based on them. They ask whether one tool serves both.

Anthropic's redesigned Claude projects, released in beta in Claude Code on September 17, 2026, handle both through threads, the sessions within a project that carry out the work. What a thread does depends on what the project has been given. With repositories connected, as in Priya's case, a thread opens pull requests and runs her tests. With documents, as in Tom's, it reads them and drafts. Anthropic also says that Claude checks in and follows through on work in a project.